**How do I switch off a marketplace plugin in a Claude Code settings file, and which name do I use for it?**

Plugins installed from a marketplace you added have ids ending in `@<marketplace>`. Set that id to `true` or `false` under `enabledPlugins`:

```json
{
  "enabledPlugins": {
    "<name>@<marketplace>": false
  }
}
```

For `<name>`, use the plugin's entry name in `marketplace.json`. That can differ from the `name` in the plugin's own manifest, and the entry name is the one `claude plugin list` displays. After disabling or enabling a plugin outside the `/plugin` panel, run `/reload-plugins` or start a new session so the change reaches your session.